**Q: I'm building a dashboard on the TypeScript Agent SDK that shows artifacts, and I want to badge the ones that colleagues shared with the user. Sometimes the rows have a `rel` field and sometimes they don't. What decides that?**

The scope of the listing decides it. When the `Artifact` tool lists with a scope other than `"mine"`, each row in `artifacts` carries `rel`. A value of `"mine"` marks an artifact that the user owns, and `"shared"` marks one that was shared with them. The output also includes a top-level `scope`, either `"shared"` or `"all"`, recording which non-default scope produced the listing.

On a default listing, both `rel` and `scope` are absent from `ArtifactOutput`. Your badge logic can rely on `rel` only for non-default listings, so treat both fields as optional.